Bundling runnable scripts together with instructions, instead of relying on prose alone, was the capability that made Rocket Money's design for Rowan come into focus. The team wanted routine jobs like subscription cancellations to run as code, with an agent stepping in to fix the code when a website changed. The idea took clear shape once they saw Agent Skills.